**How to update the vendored httpx-aiohttp in the Anthropic SDK for Python**

The directory `src/anthropic/_vendor/httpx_aiohttp/` in anthropics/anthropic-sdk-python holds a vendored copy of httpx-aiohttp, meaning library code copied into the SDK rather than installed as a dependency. Its NOTICE.md sets out the update procedure.

1. **Re-copy from upstream.** The present copy is limited to `__init__.py`, `client.py` and `transport.py` from `src/httpx_aiohttp/httpx2/`, the `httpx2` variant, taken from the `httpx_aiohttp-0.2.0.tar.gz` source distribution (sdist). The httpx-1.x variant of the upstream package is not part of it.
2. **Re-apply listed modifications.** Any change that NOTICE.md lists under Modifications and that upstream still lacks has to be applied again.
3. **Record other edits.** Any further change goes under Modifications as well.

For checking the present copy, NOTICE.md lists these sha256 hashes of the sdist and of the files inside it:

```
httpx_aiohttp-0.2.0.tar.gz  d4796b981f04734f1d1db9b4d9326ea16bc994f126460b93b69036262cd4a9d8
__init__.py   f1925ca049c372847b66b7842408ba7dd603751ccf07a3af97cc19e1f4a72aa5
client.py     c7f6cb750732322ef8bbc18ae129d74076e45b0245ebfb09ce2425d2b1461fa8
transport.py  d87ff5540bd66964700e29c1e69ca0c0cdef9780facf530c17050f22d564f93c
```

The file hashes describe the files as they are in the sdist. Each vendored file begins with a provenance header that Anthropic PBC added in 2026. Beneath it, `__init__.py` and `client.py` match upstream byte for byte, while `transport.py` departs from upstream only by the listed modifications.

The SDK's linting and type-checking do not cover this directory. The `_vendor` entries in `pyproject.toml` exclude it so that comparing the code with upstream remains easy.